Two maintainers of a city bus timetable app want an AI programmer that never searches or fetches from the web, and they want its settings reviewed in pull requests like their other Terraform code. The Anthropic Terraform provider, which is in beta and may have breaking changes, declares a Claude Managed Agents agent with the `anthropic_beta_agent` resource:

```hcl
resource "anthropic_beta_agent" "assistant" {
  name  = "Coding Assistant"
  model = { id = "claude-opus-5-6" }
  tools = [{
    agent_toolset_20260401 = {
      default_config = { permission_policy = { auto = {} } }
      configs = [
        { web_fetch = { enabled = false } },
        { web_search = { enabled = false } },
      ]
    }
  }]
}
```

The `model` object selects `claude-opus-5-6`, and the two `configs` entries switch off the web tools by name. `default_config` sets the permission policy to `auto`. Under that policy a tool call can pause until the client approves or denies it, so the maintainers' application must be ready to give that answer.